The thinking-with-tools pattern in Anthropic's tutorial "Build an agent that thinks across tool calls," in which Claude reasons between one tool call and the next, has stable status. That status holds on each of these platforms:

- Claude API
- Amazon Bedrock
- Amazon Bedrock (bedrock-runtime)
- Claude Platform on AWS
- Claude Models on Google Cloud (Anthropic managed)
- Claude Models on Google Cloud (Google managed)
- Microsoft Foundry